Substituting what a tool returned, so that the model receives different content from the original output, is a job for a post-tool hook. In the Claude Agent SDK for Python, version 0.1.74 made this possible for every tool, where MCP tools are only one case. The hook supplies the replacement through `PostToolUseHookSpecificOutput`, in the field named `updatedToolOutput`.